Mei, a game developer, already has Claude Code busy in her terminal on a rendering bug. She has two more chores, a dependency cleanup and a set of missing tests, and she would like them handled somewhere other than her terminal.

Cloud sessions in Claude Code fit. Beyond the terminal, additional Claude Code sessions can run in the cloud from claude.ai/code, so Mei can open that site and start the cleanup and the tests there.

If she has already begun one of those chores locally, the `&` command sends a session to the cloud. When she later wants to pick the work up on her own machine, `claude --teleport`, or `/teleport` from inside a session, continues a cloud session locally.